**Two access decisions for Claude in Slack**

Rolling out Claude in Slack involves one decision about people and another about channels. The channel decision is made individually: each Slack channel that Claude may access is chosen on its own. The people decision follows roles, the same way it does for every other Claude surface. For Claude Tag, which is in beta on Team and Enterprise plans, that role-based grant is made through Member Access.